A product designer sits in two groups at her company, Design and Contractors. The admin hid a prototyping plugin from Contractors and pre-installed it for Design, and is surprised to find the plugin active in the designer's Claude account.

This is how group-level plugin access works on Claude Enterprise plans. When a member belongs to two or more groups with different settings for the same organization plugin, the most permissive setting applies. From most to least permissive, the order is Required > Installed by default > Available to install > Not available.

Because "Installed by default" from Design outranks "Not available" from Contractors, she gets the plugin installed by default. Had Design been set to "Available to install" instead, she would see the plugin on the Discover tab and could add it herself.